**The Foundation and the Final Measure of a Problem-Selection Framework**

Anthropic's bio-research plugin, published in the knowledge-work-plugins GitHub repository, contains the scientific-problem-selection skill, which guides scientists through choosing, evaluating and troubleshooting research projects in conversation. Two parts of the skill frame the rest: the work it is built on and the standard by which it judges success.

Its foundational reference is a single paper:

> Fischbach, M.A., & Walsh, C.T. (2024). "Problem choice and decision trees in science and engineering." *Cell*, 187, 1828-1833.

The authors are M.A. Fischbach and C.T. Walsh, the journal is *Cell*, the year is 2024, the volume is 187, and the article occupies pages 1828-1833. Directly beside this citation, the skill adds the note "Based on course BIOE 395 taught at Stanford University." The skill therefore points to both a journal article and a Stanford course as its background.

The standard of success appears among the skill's expected outcomes, which are sorted into three horizons. The first is immediate, meaning the point after the scientist completes the workflow. The second is 6-month, and the third is 2-year. One item among them is singled out: "time well-spent," which the skill labels the ultimate measure.

Time also figures in one of the skill's core concepts, which it calls the Time Paradox. By the skill's account, scientists typically spend days choosing a problem and years solving it, an imbalance that limits impact. The skill says its purpose here is to help scientists invest more time in choosing wisely.